Greta just saved a new link between Claude and her publishing company's CRM, and before telling the ad sales team she wants proof that it works and runs under the right account.

Verifying the Claude Tag Salesforce connection takes two checks. First, she goes to a channel where the connector is on, starts a new thread, and sends a request like this:

```text
@Claude list the five most recently modified Opportunities in Salesforce.
```

Second, she opens Salesforce Setup and looks at the login history of the integration user, the dedicated user set as the connected app's run-as user. The login history lets her confirm that the call landed under that user.